The morning after an update, engineers at a logistics firm can no longer connect Claude Desktop to their staging servers over SSH, although those servers are approved. All of them reach staging through a gateway machine that nobody put on the list.

Claude Desktop 3.1623.0 or later checks jump hosts, also called bastions, against `sshHostAllowlist`, the setting that lists the hosts allowed for SSH remote sessions. It checks the hosts in the `ProxyJump` that the device's `~/.ssh/config` sets for the session's host, or in a `ProxyCommand` written as `ssh -W %h:%p <host>`. Connecting or reconnecting fails if one of them isn't listed.

The administrator adds the gateway's hostname to the allowlist and has users quit and reopen Claude Desktop. Ideally, jump hosts are added before devices update. Users can start sessions on any listed host, so the gateway belongs on the list only if that is acceptable.